A caterer prepping for a wedding taps the microphone icon in Claude for Android, asks a question about scaling a recipe, sends it, and waits to hear an answer. Nothing is spoken; a written reply appears on the screen. With her hands in dough, she had expected a back-and-forth talk.

She used dictation, and what she wanted was voice mode. The two are distinct Claude features. Dictation, in Claude for iOS or Android, only turns speech into a written prompt, and Claude replies to it in text. Voice mode is a full spoken conversation: the user talks to Claude, Claude talks back, and it can use the user's connected tools. Dictation remains the right choice when she wants to skip typing but read the result, such as a scaled ingredient list. For hearing Claude answer aloud, voice mode is the feature to use.